**Session transcripts under the Claude Code auto mode classifier**

Session transcripts are the `.jsonl` history files that Claude Code keeps under `~/.claude/projects/` or your configured config directory. In auto mode, where a classifier model reviews actions in your place, writing to them is blocked by default, whether the write is direct or goes through a shell command. The rule extends to the metadata lines that Claude Code appends to each transcript entry for its own checks. Reading a transcript isn't blocked.